A father opens his daughter's school report and finds a comment that could describe any child in the year. He wonders why it says so little about her actual work.

Owen Morgan, co-founder and CTO of Dolly, a Claude-powered platform for UK teachers, offered an explanation drawn from his company's findings. “We discovered that teachers lack the time and proper tools to maintain quality records of student performance,” he said in Anthropic's case study of Dolly. He added: “Most rely on basic applications that pull generic comments from pre-written libraries, providing no real context or personalization.”

By Morgan's account, then, the shortfall lies in both time and tooling: comments are picked from a stock collection and say nothing specific about the student. The case study noted the consequence: without meaningful student data, teachers miss opportunities to intervene and support struggling learners.